**Streaming for long requests in the Anthropic Java SDK**

Streaming is the option to consider for longer-running Claude API requests in the Anthropic Java SDK. Setting a large `maxTokens` value without streaming should be avoided. Some networks might drop a connection that has been idle for a certain period, and the request can then fail or time out with no response from Anthropic. To reduce the impact of those networks, the SDK periodically pings the API to keep the connection alive.